**Since Mythos is restricted, do you pay a premium for it in batches? And who do I even ask to get in?**

There is no premium over Fable. In the Message Batches API, each Claude Mythos model matches the corresponding Claude Fable version. Claude Mythos 5.2 costs $4 input and $20 output per MTok (million tokens), like Claude Fable 5.2. Claude Mythos 5.1 and Claude Mythos 5 cost $5 input and $25 output per MTok, like Fable 5.1 and Fable 5.

The difference is access. These Mythos models have limited availability: only organizations verified through one of Anthropic's verification programs, such as the Cyber Verification Program, can use them. To request access, apply to the program that covers your use case.